A student using Anthropic's legal-clinic plugin (anthropics/claude-for-legal) for a routine client letter is meant to see which teaching mode was in effect and how the work was divided. The output is to name the mode, say that the supervisor's guide set it, and describe what the student did versus what the skill did. The `client-letter` skill requires this of Claude under all three postures (`assist`, `guide`, `teach`) in a statement that begins "Pedagogy mode: [assist/guide/teach]".